`autoCompactWindow` is an optional frontmatter field for Claude Code subagents that lowers the auto-compact window for the one subagent whose file contains it. Its value is a token count, and that count must be `100000` or more. The field requires Claude Code v2.1.296 or later.

```yaml
---
name: repo-auditor
description: Audits a large repository and reports what it finds
autoCompactWindow: 100000
---
```